The XLSX workbook produced by report-builder, a reporting skill in Anthropic's Small Business plugin, has a fixed layout. A summary tab comes first, each metric group gets its own tab, and the final tab holds the raw data pulled for the report. That last tab exists so the business owner can check the math. The skill instructs Claude to build the workbook with a script rather than by hand.